Platform engineer Samir copies a long-lived secret into every build job that calls Claude from Python, and he patches extra request headers in by editing code for each environment. He wants the jobs to authenticate with their own identity instead.

Workload Identity Federation in the Anthropic Python SDK is the feature to look at. Version 0.98.0, released on 2026-05-04, added it to the client together with interactive OAuth and auth profiles. The same release added support for setting headers through environment variables, which addresses his per-environment code edits.

One day later, version 0.99.0 (2026-05-05) allowed targeting a workspace for the OIDC (OpenID Connect) federation token exchange. Samir's build jobs belong to a specific workspace, so he sets 0.99.0 as the minimum. A team that needs only interactive OAuth or auth profiles is covered from 0.98.0.